Adding up every Slack user's Claude Tag spend can produce a number below the organization's Claude Tag total, because some work has no person to attribute it to. That includes `monitoring` spend from the channel session's own work, routines with an unidentifiable creator, and `proactive` spend from work Claude began by itself in a thread that Claude, a bot or another app opened. The beta cost endpoint of the Claude Enterprise Analytics API reports such spend in the row where `claude_tag_user_id` is null.